Devon is building a marketing tool that should notice what people are talking about and publish a short video on it. His first attempt was one massive prompt for Claude, and he can't see where the video creation and posting would fit.

A chaining workflow, which divides a large task into smaller steps performed in order, lays the tool out as six steps:

1. Find related trending topics on Twitter.
2. Select the most interesting topic, using Claude.
3. Research the topic, using Claude.
4. Write a script for a short-format video, using Claude.
5. Create the video with an AI avatar and text-to-speech.
6. Post the video to social media.

Claude handles steps 2, 3 and 4 as separate focused requests. The chain also holds the surrounding steps that gather the trends, produce the video and publish it.